**Mapping an AKS managed identity to an Anthropic service account**

To let one managed identity behind an Azure Kubernetes Service (AKS) pod call the Claude API as an Anthropic service account, you tie together an issuer (`fdis_...`), a service account (`svac_...`), a workspace (`wrkspc_...`), an OAuth scope and an access token lifetime, plus the Microsoft Entra v2.0 claims to match. `<APP_ID>` is the audience app registration's client ID. The object holding all of this is a federation rule:

```json
{
  "name": "azure-inference-worker",
  "issuer_id": "fdis_...",
  "match": {
    "audience": "<APP_ID>",
    "claims": { "oid": "<object ID>", "tid": "<TENANT_ID>" }
  },
  "target": { "type": "service_account", "service_account_id": "svac_..." },
  "workspace_id": "wrkspc_...",
  "oauth_scope": "workspace:developer",
  "token_lifetime_seconds": 600
}
```